Getting a reply from Claude Opus 5.6 in Python, by way of Google's Agent Platform, starts with the Google Cloud project: data sharing must be on, or zero data retention must be approved for the model, or the request fails with a 403. The SDK install comes next.

```bash
pip install -U "anthropic[vertex]"
```

The script then builds a client for the global endpoint and sends one user message.

```python
from anthropic import AnthropicVertex

project_id = "MY_PROJECT_ID"
region = "global"
client = AnthropicVertex(project_id=project_id, region=region)

message = client.messages.create(
    model="claude-opus-5-6",
    max_tokens=1024,
    messages=[{"role": "user", "content": "Hey Claude!"}],
)
```

`AnthropicVertex` is the class that connects the Python SDK to Claude Models on Google Cloud (Google managed).